# Client capabilities in the Model Context Protocol (schema 2026-07-28)

An MCP client describes what it can do with a `ClientCapabilities` object. Version 2026-07-28 of the Model Context Protocol schema names five fields, and every one of them is optional. The list is open-ended: any client can define additional capabilities of its own.

**`experimental`** holds experimental, non-standard capabilities. Its type is `{ [key: string]: JSONObject }`, so each string key maps to a JSON object.

**`roots`** is present if the client supports listing roots. The minimum baseline declaration is `{ "roots": {} }`.

**`sampling`** is present if the client supports sampling from an LLM. The baseline form is `{ "sampling": {} }`, and two optional sub-fields, `context` and `tools`, can be added to it.

**`elicitation`** is present if the client supports elicitation from the server. Its optional sub-fields are `form` and `url`. Declaring both announces form mode and URL mode, while an empty object implicitly announces form mode only.

**`extensions`** lists optional MCP extensions. Each key is an extension identifier such as `io.modelcontextprotocol/oauth-client-credentials`, and each value is that extension's settings object. An empty object means support with no settings. Keys MUST follow the `_meta` key naming rules, with a mandatory prefix.

Two of the five fields carry a deprecation notice. Both `roots` and `sampling` are deprecated as of protocol version 2026-07-28 under SEP-2577, and both remain in the specification for at least twelve months.

A client that uses the two deprecated fields at baseline, accepts form elicitation only, and supports one extension without settings sends this object:

```json
{
  "roots": {},
  "sampling": {},
  "elicitation": {},
  "extensions": {
    "io.modelcontextprotocol/oauth-client-credentials": {}
  }
}
```